**Approving `billing:attribution offline_access` again (Claude Platform Linked billing, beta)**

If the connection between your user profile and a customer's Claude organization already has the scopes `billing:attribution offline_access`, a repeat approval of those same scopes yields no new tokens. The code exchange returns `invalid_grant`, and the existing connection is left as it was. Getting new OAuth tokens for such a connection takes two steps: unlink the customer, and then have them link again.